# Pull request: tighten handling of Terraform state, plans and logs

**Repository:** Claude Platform infrastructure, managed with the Anthropic Terraform provider (`anthropics/anthropic`)

## State moves off laptops

This change replaces local state with a remote backend: S3, encrypted with a KMS key and restricted by least-privilege IAM. The backend is versioned, access-logged and access-controlled, and it supports locking. Read access goes to the applying pipeline and to no one else. GCS with a customer-managed key and HCP Terraform were the other suitable candidates. No `.tfstate` file is ever committed to the repository.

## Secret variables become ephemeral

Write-only arguments are the provider arguments whose names end in `_wo`, such as those on vault credentials. A saved plan file captures the value of each variable that isn't ephemeral, so the variable feeding such an argument now reads:

```hcl
variable "vault_secret" {
  type      = string
  ephemeral = true
}
```

## CI artifacts are handled as secrets

Saved plans, along with any state or plan artifact that CI produces, are treated as secrets from now on.

## An opt-in debug step

For troubleshooting, a manual job records every request and response that the provider exchanges:

```bash
TF_LOG_PROVIDER=DEBUG terraform apply 2> provider.log
```

The provider redacts its own credentials and schema-sensitive fields in the logged API traffic. That redaction doesn't cover every place a secret can appear, so whoever runs the job checks `provider.log` before passing it on.

## Reviewer checks

- Backend read permissions list only the pipeline.
- Every variable that supplies a `_wo` argument sets `ephemeral = true`.